Spotify has optimized for getting a developer's idea into production quickly for as long as the company has existed, Niklas Gustavsson said in his Office Hours conversation with Anthropic's Boris Cherny. The Chief Architect and VP of Engineering explained that Spotify has lots of ideas to validate and explore, with feedback coming from internal users in some cases and external users in others. In both cases, Spotify found that iterating faster produced better products and got them to users sooner. He added that agents are certainly part of that loop.